At a greenhouse-automation company, an agent is supposed to summarize last night's temperature and humidity readings. The only login the developer has handy for the sensor service is the owner's key, which can also rewrite watering schedules and delete devices.

In Claude Managed Agents, secrets live in a vault, the credential store attached to a session. A vault does not shrink a key's powers: the agent can do anything the key allows. If the agent behaves unexpectedly, every permission beyond the task widens the blast radius, meaning the amount of damage that can follow.

The developer should obtain a key from the sensor service that covers only reading measurements and store that one. On an `environment_variable` credential, `networking.allowed_hosts` adds a different limit: it controls which hosts the secret is substituted for, while the key's own scope decides which actions succeed there.